A developer on an agency web team keeps a browser tab open and checks it often, worried about being cut off in the middle of a refactor.

Claude Desktop 19.56994.0 or later warns Claude for Government users before that point. A warning appears above the message box in Chat, Cowork and Code soon after she has used 90% of her 5-hour limit or 75% of her 7-day (weekly) limit. The 5-hour warning can appear as early as 75%. If she reaches either limit, the app tells her which one and when it resets.

Two gaps remain. During a large task she might reach a limit before any warning shows. The warnings also cover only her personal limits, and they say nothing about her organization's credit balance or spend cap.